Adding "double-check your answer" to a prompt raises cost on Claude Opus 5 and does not make the results better. The phrase "re-verify before responding" has the same drawback. Each one stacks a requested re-check on top of checking that the model is already doing, so the two compound. A developer reviewing prompts for Claude Opus 5 should avoid such lines and rely on the model's unprompted ability to catch and repair its errors, which is its self-correction behavior.